Kofi is the platform engineer at a video game studio. The dialogue team has its own workspace in the studio's Anthropic organization, and he wants a script to inspect and adjust the caps on its API traffic. His draft passes the workspace ID as the first argument to both calls, which is wrong for one of them.

The Anthropic TypeScript SDK's beta resource `client.beta.organization.workspaces.rateLimits` has two methods with different first arguments. `list` takes the workspace ID and returns `BetaWorkspaceRateLimitsPageCursor`. `update` takes the rate limit ID, not the workspace ID, and returns `BetaWorkspaceRateLimit`.

```ts
// client: the SDK client; params: the request parameters
// GET /v1/organizations/workspaces/{workspace_id}/rate_limits
await client.beta.organization.workspaces.rateLimits.list(workspaceID, { ...params });

// POST /v1/organizations/workspaces/{workspace_id}/rate_limits/{rate_limit_id}
await client.beta.organization.workspaces.rateLimits.update(rateLimitID, { ...params });
```

The update path contains both IDs, which makes the mix-up easy, but the first argument is the rate limit's ID.